`effort.level` and `thinking.enabled` are two fields in the JSON that Claude Code passes to the status line on stdin. Both were added in version 2.1.119, which shipped on April 23, 2026. From that release, a status line reading the stdin JSON had these two values available, one for the effort level and one for whether thinking was enabled.